Three questions shape how an organization should run Claude on AWS, in Anthropic's account. What does the compliance team require? What do the engineers already work with? How many people across the company need access? Because the answers differ from one organization to another, Anthropic says no single path exists. This framing comes from the on-demand webinar "Enterprise Transformation with Claude on AWS: Paths to Production", which covers four such paths.